A shared spreadsheet, updated by hand whenever requests start failing, is how a tutoring-app vendor tracks which school districts are still approved. The vendor offers Enterprise Frontier Safeguards (EFS) to those districts and wants its admin dashboard to fill itself in.

Claude Platform gives such a vendor status fields and events in three parts: status values, features, and a status change event. Status values are read from `programs.efs.status` on each district's user profile, where `rejected` means moving that traffic off EFS. A feature can read `inactive`, which is a question for the Anthropic account team unless the vendor removed the eligibility mark. The event, `user_profile.program_status_updated`, arrives through organization webhooks, which are available only on Claude Platform.

The event doesn't cover every change, so the dashboard also retrieves profiles on a schedule. For districts on zero data retention (ZDR) instead, the rules for stopping ZDR replace the `rejected` and `inactive` handling.